Proxy configuration, video preference settings and the streaming join context each have their own struct in the Windows Video SDK API reference of the Zoom plugin (anthropics/knowledge-work-plugins). For proxy configuration the name is `tagProxySettings`, and for video preferences it is `tagVideoPreferenceSetting`, ending in the singular "Setting". Anyone looking up the streaming join context by the word "Streaming" will miss its identifier, because that reference writes it with "Steaming": `ZoomVideoSDKSteamingJoinContext`.

```cpp
struct ZoomVideoSDKSteamingJoinContext {
    // Streaming join context
};
```